The director of academic technology at a university has been asked by his provost for data from the campus Claude accounts. He is the designated manager of those accounts, yet the data access that he expected isn't active.

Nothing is broken. His university uses Claude for Education, where Primary Owner Data Exports, the Audit Log and Thumbs Feedback all start out disabled. Anthropic recognizes that universities may have legitimate needs to access data, and the route for those situations runs through Anthropic support. As the Primary Owner, meaning the person designated to manage the university's Claude for Education accounts and associated data, the director needs to reach out to Anthropic support to request and enable access. The request has to come from the Primary Owner, so he contacts support himself.